**Doesn't `client_credentials` always mean a client secret? I hoped that federating Okta to the Claude API would get shared secrets out of my deployment.**

A client secret is not required. When you configure client authentication on the Okta service app for Claude API Workload Identity Federation, select **Public key / Private key**, the method named `private_key_jwt`. Register the workload's public JSON Web Key (JWK) with the app. The workload then authenticates to Okta's token endpoint with a client assertion JWT signed by its private key, and no shared secret is stored.

Using a client secret remains an alternative if your environment can store one securely. Whichever method you select, make sure that it follows your company's guidance and security practices.